An estate agent's listing tool should draft captions from property photos. Some photos are on the agency's public website, some are held as raw bytes after upload from a phone, and others are already referenced by a file ID. Jerome wonders if he must convert them all to one format.

He doesn't. In the beta Claude Messages API (`POST /v1/messages`), an image content block has `type: "image"` and a `source` of one of three kinds: base64, URL or file.

```json
{"type": "image", "source": {"type": "url", "url": "https://example.com/kitchen.jpg"}}
```

```json
{"type": "image", "source": {"type": "file", "file_id": "YOUR_FILE_ID"}}
```

Website photos use the URL source, stored ones use the file source with `file_id`, and phone uploads go in as a base64 source. Each image block sits in a message's `content` array.